**Finance noticed that a single user question produced four billed Claude API calls. Is that a bug in how we continue long answers?**

That is expected with Resumable Messages, the beta feature that lets one assistant turn span several requests. The Claude API bills every request that it serves: the opening request, each request that resumes from a token, and any retry. Each resuming request also counts the earlier output as input, so the cost of a turn rises with every round.

Set a budget for the turn and stop resuming when you reach it, because a turn can pause many times. If the Python SDK resumes for you, `BetaAutoResumeMiddleware(max_resumes=3)` caps the resuming requests per turn, and the API bills each of those requests too.